**Computer use tool versions and their status**

Computer use, a client-implemented Claude tool, is available on the Claude API, Claude Platform on AWS, Amazon Bedrock, Google Cloud Vertex AI and Microsoft Foundry. The `computer_toolset_20260801` version is generally available and needs no beta header. `computer_20251124` and older versions are beta on all five platforms. Claude Opus 5.6 and Claude Sonnet 5.6 reject those earlier tools, so they need the toolset, and this holds on Amazon Bedrock too.